**Q: I removed the `tunnel-setup` Secret from our Helm install of the Claude Enterprise MCP tunnel stack. Now `certificates.setupTokenSecret` points at something that doesn't exist, and I like tidy configs. Do I have to delete that value before the next upgrade breaks?**

Leave the value where it is. `certificates.setupTokenSecret` stays in place for that install after the setup token's Secret is deleted, because later upgrades and syncs work without the Secret. The dangling reference is the expected state, since a running install doesn't need the setup token.

The cleanup that does remain is revocation. Deleting the Secret doesn't revoke the token, so if that hasn't happened yet, ask an Owner to revoke it under **Setup tokens** on the tunnel's page.